"What did we decide last week?" is a question a project assistant cannot answer if the relevant facts vanished at a context window reset. A support agent faces the same gap when a customer refers back to an earlier issue. Both need a way for Claude to record information during one session and look it up in a later one. On Claude Platform, the Anthropic-provided memory tool fills that role for any agent that needs recall of prior sessions.